A solo developer maintains a recipe-planning app whose instructions were written over several model upgrades. She suspects some of the wording was only ever there to work around an earlier model, but she does not want anything rewritten without seeing the changes first.

The `/claude-api prompt-audit` skill, one of the Claude API skills Anthropic listed in its October 22, 2026 article on folding subagents, fits her need. It can flag instructions written for older models, and it looks in three places: prompts, skills and tool descriptions. In that article, skills hold the steps, rules and judgment calls for how work is done. The audit proposes its fixes as a diff, a line-by-line view of what would be removed and added, so the developer can read each suggested change to her recipe app's instructions before she adopts it.